Several candidate speed-ups may compete for the same Claude application, for example fewer calls, fewer output tokens or less time outside the model. Picking among them means weighing them against one another on the project's eval, since `latency-optimize` calls no change a win unless quality held and the measured wait fell. For this many-candidate situation, the claude-api skill directs the agent to `shared/latency-optimization/search.md`.